When Claude assembles a design spec in Claude Cowork, reading the decisions made in a project channel and in DM threads takes the Slack connector. Fetching meeting notes and the PRD draft, then saving the completed spec to the project page, takes the Notion connector. Bringing in screenshot annotations and referring to exploration frames takes the Figma connector, the optional one of the three. Each tool Claude should use needs its own connector, and permissions and access stay under the user's control.